The Claude Code CLI reads its LLM gateway variables, such as `ANTHROPIC_BASE_URL` and the credential, from either the shell or a Claude Code settings file. It is one of several surfaces. The others are the VS Code extension, the desktop app, GitHub Actions, the Agent SDK, and the cloud surfaces, which include Claude Tag and the web.